**Skipping a deferred tool call when resuming with `-p`**

When you resume or continue a Claude Code session using `-p`, you can have a deferred tool call skipped. Keep in mind that Claude remains able to make the same call again. Starting with Claude Code v2.1.328, the environment variable for this is `CLAUDE_CODE_DISABLE_DEFERRED_TOOL_RESUME`, with the value `1`. An entry under the `env` key of a settings file is not honored, so set it in the shell instead, as in this Windows CMD line:

```batch
set CLAUDE_CODE_DISABLE_DEFERRED_TOOL_RESUME=1
```